A cleanup script at a weather-alert startup is set to delete the old Amazon S3 bucket the moment a workspace is repointed to a new one. It should be held back.

Both buckets are customer-owned storage, the Enterprise Frontier Safeguards (EFS, in beta) feature that keeps a workspace's Sealed Safety Data in the customer's cloud account. Moving a workspace to a different bucket, or off EFS, doesn't take effect right away. After a move between two Amazon S3 buckets in one save or request, new Sealed Safety Data can still go to the old bucket for a while. Keep the old bucket, and keep Anthropic's access to it.

That move doesn't by itself send new data to Anthropic-managed storage. Detaching the old bucket first can, so in the Admin API, register and activate the new bucket, then send the attach request with the new bucket's ID.